The DRAFT disclaimer in the example Step 4 summary of the clinical-trial-protocol skill, from Anthropic's healthcare plugin (anthropics/healthcare), states that the protocol is preliminary and lists five things it requires. IRB stands for Institutional Review Board, IND for Investigational New Drug, and IDE for Investigational Device Exemption.

```
⚠️  DRAFT STATUS: This protocol is preliminary and requires:
  • Biostatistician review and validation of sample size
  • Clinical expert review of all content
  • IRB approval before implementation
  • FDA Pre-Submission or IND/IDE feedback
  • Legal/compliance review
```